**Oops. I archived the wrong agent in Claude Managed Agents ten minutes ago. Where's the restore call?**

There isn't one. ArchiveAgent (`POST /v1/agents/{agent_id}/archive`) puts an agent in its terminal state, and the API has no unarchive operation.

The agent you archived is now read-only, so its configuration can't be changed, and new sessions cannot reference it. Sessions that were already using it are not cut off; they continue. For new sessions you will need a different agent, either one you already have or one that you save with CreateAgent (`POST /v1/agents`).

The same permanence applies to `client.beta.agents.archive` in Python and TypeScript and to `client.Beta.Agents.Archive` in Go. These are beta endpoints that use the `anthropic-beta: managed-agents-2026-04-01` header.